**`mcp__ccd_window__open_session_in` deny rule**

A deny rule for `mcp__ccd_window__open_session_in` stops Claude in local Claude Desktop Code tab sessions from opening sessions on screen. A deny rule is an entry in the `deny` list under `permissions`. Add this one to `~/.claude/settings.json` or to the organization's managed settings:

```json
{
  "permissions": {
    "deny": ["mcp__ccd_window__open_session_in"]
  }
}
```

If the organization sets `allowManagedPermissionRulesOnly`, the rule belongs in managed settings, so ask the administrator to add it there.